**Q: The `SubQuestion_Query_Engine` notebook in the Claude Cookbooks is the one for sending queries to different indices, isn't it?**

No, that describes a different notebook. `SubQuestion_Query_Engine`, in the `third_party/LlamaIndex` folder of anthropics/claude-cookbooks, shows how to use LlamaIndex's `SubQuestionQueryEngine` to answer complex user queries that span multiple documents. Routing user queries to different indices is the job of `RouterQueryEngine`, which has its own notebook in the same folder, `Router_Query_Engine.ipynb`. Both engines come from LlamaIndex, a data framework for LLM-based applications that benefit from context augmentation. For a complicated question whose answer is spread over several documents, `SubQuestion_Query_Engine` is the matching cookbook.